**Need to change which hosts a Claude Tag federated connection allows. Where?**

The **Edit connection** dialog handles that. A federated connection (a gateway, AWS role, Google Cloud identity, or authorization server that accepts Claude Tag's short-lived identity token) is listed as a connector, so start from there:

1. Go to the **Claude's connectors** tab under **Claude's access** at `claude.ai/admin-settings/claude-tag` and find the connector. The search accepts a name or host.
2. In the connector's **Access from** table, open the connection's **⋮** menu.
3. Choose **Edit**.

The **Edit connection** dialog opens, and you edit the allowed hosts there.